**Q: My SDK code for Claude Managed Agents never mentions a beta flag, but I'm porting it to plain HTTP. Do I need to add anything?**

Yes. Claude Managed Agents has beta status, and each request to a Managed Agents endpoint needs a beta header. The SDK and the `ant` CLI set it for you, which is why you never saw it. In raw HTTP requests you send it yourself, with the value `managed-agents-2026-04-01`:

```
anthropic-beta: managed-agents-2026-04-01
```

One caveat applies: if the documentation page for the specific feature you are calling gives different header instructions, follow those.